A container that crashes silently with no logs after handler init can, in the riv2025-long-horizon-coding-agent-demo (archived), point to IAM policies on the wrong role. The container runs as `claude-code-agentcore-role`, so the Secrets Manager, SSM and CloudWatch policies need to land there rather than on the `AmazonBedrockAgentCoreSDKRuntime-*` role. Which role receives them depends on the CDK value given in `cdk deploy -c agentCoreRoleName=...`. Running `make deploy-infra` supplies the right default for `agentCoreRoleName` without manual input.